**Making the reply-capture script run when a turn ends**

To have `e2e-stop-hook-capture.sh` run when Claude finishes a turn on a Claude Code self-hosted test runner, the script must be listed under the `Stop` event in the runner host's `~/.claude/settings.json`. The path is wrapped in escaped quotes and starts from `$CLAUDE_CONFIG_DIR`, the type is `command`, and the timeout is 10:

```json
{"hooks":{"Stop":[{"hooks":[{"type":"command","timeout":10,"command":"\"$CLAUDE_CONFIG_DIR/hooks/e2e-stop-hook-capture.sh\""}]}]}}
```

That JSON is the capture hook's settings block, merged into the file. Self-hosted environments are in public beta for Team and Enterprise plans.